**Where a Workspace stores data and which inference geo it defaults to**

The geographic region in which an Anthropic Workspace's data is stored cannot change once the Workspace is created, and "us" is the available value. A separate setting supplies the inference geo for requests that leave that parameter out, with "global" and "us" as the choices. The Anthropic Terraform provider reports the first as `workspace_geo` and the second as `default_inference_geo`, both nested under `data_residency` in the `anthropic_workspace` data source.